The closing instruction of Anthropic's IT support prompt turns the first exchange into a comprehension check. It follows the knowledge base entries and the required `<response>` format, which holds the entry used and the answer. It reads:

```text
Write some test questions for yourself and answer them using the knowledge base, just to make sure you understand how to use the knowledge base properly.
```

In the example, Claude produced two test scenarios, one about an email password and one about working from home, and wrapped each answer in `<response>` tags as required.